**Giving a managed agent the skills stored in a GitHub repository**

Skills kept in a GitHub repository can reach a Claude Managed Agents agent by mounting the repository. As the session starts, they are discovered and injected into the agent. A later request that fits one skill's description triggers the read-then-follow protocol, in which reading the skill comes before acting on it. According to CJ Avilla's July 2026 Claude Cookbook recipe, the directory that is discovered this way sits at the repository root and is named `.claude/skills`.